An application that needs a text field from Claude to stay within a certain length must verify the length itself, even when the request carried a schema. The same care applies to a string inside a tool input generated with strict tool use (`strict: true`). These checks fall to the developer because structured outputs on the Claude API leave string lengths, along with some nonstandard JSON Schema keywords, unenforced.